The Admin API's user management beta for Claude Enterprise is meant for IT and admins, the department that Anthropic's July 14, 2026 changelog entry lists for it. With it, IT can onboard and offboard people from its own systems. The entry gives the product as Claude and the account type as Enterprise, and the beta is open to all Claude Enterprise organizations.